**New to CVP Defense Access here. Do we need hardware keys or passkeys from the first day, or is there time to roll them out?**

You have some time, but MFA of some kind is required immediately. For an organization with Defense Access in Anthropic's Cyber Verification Program (CVP), every account that can sign in to the Granted Workspace, or that holds credentials for it, must have multi-factor authentication (MFA) enabled at the time of access. The stricter rule arrives by December 15, 2026, called the Cutoff Date. By then those accounts must use phishing-resistant MFA, meaning a FIDO2/WebAuthn security key, a passkey, or a smartcard/PIV, and email magic-link sign-in must be disabled. SMS, voice, emailed codes, authenticator-app codes, and push approvals do not count as phishing-resistant.